The Code with Claude Code of Conduct describes how staff at the 2026 conference handle a report made in person. Staff make sure that the reporter is safe and cannot be overheard, and they may involve other staff so that the report is handled properly. Once the person is safe, staff ask what happened. The reporter may bring someone along for support, will not be asked to confront anyone, and will not have their identity disclosed to the individual involved or to other attendees.